Yusuf's company gives its models internal names such as `corp-model-a`. As the administrator of Claude Desktop on third-party (3P), he wants to decide which of them checks employee-made skills for malicious content, but the names say nothing about the model family.

That check is skill scanning, and Claude Desktop picks its model from the organization's model list, preferring Opus, then Sonnet, then Haiku, then another model. When model IDs don't contain "opus", "sonnet", or "haiku", the administrator sets `anthropicFamilyTier` to one of those values on the `inferenceModels` entry that should run scans. Yusuf finds the entry for his chosen model and sets the key there.

The key affects more than scans. `anthropicFamilyTier` also makes that model stand in for its tier in tasks and Code sessions, so Yusuf should choose a model that he accepts in that role as well.